**Q: We swapped out the server API key last week. Surely the old one stays dead after I restore an older self-hosted Claude Managed Agents backup on Docker Compose?**

The old key works again unless you act. Before starting the server, put the new key in the `.env` of the release that you're starting:

```
CMA_SERVER__API_KEY=<new key>
```

The terminal matters too. Compose hands `ANTHROPIC_API_KEY`, `ANTHROPIC_AUTH_TOKEN`, and `ANTHROPIC_BASE_URL` to the `cma-server` service, so start that service from a terminal where none of the three is set. If you exported `COMPOSE_FILE` for the stack, export it in this terminal as well. Keep the terminal open, because you'll start the sandboxes from it later.